Planning a reading group for department heads, a transformation consultant wants to split Anthropic's playbook on AI in regulated science into weekly sessions. He first needs to know how it is laid out.

The Enterprise AI Transformation Guide for Life Sciences has four numbered parts:

1. "Lay the foundation," about building the architecture that makes AI deployments stick.
2. "Launch a pilot," about choosing the right projects and learning rigorously from every one.
3. "Scale impact," about moving from isolated wins to AI across discovery, clinical and regulatory work.
4. "Real results," with before-and-after numbers from four organizations.

The consultant can assign one part to each of four sessions. The guide is downloadable from Anthropic's Life sciences AI adoption index page on claude.com.